**One qualified yes and one no for mid-generation advice**

A qualified yes on zero data retention and a no on HIPAA describe calls in which a Claude executor model asks a higher-intelligence model for a plan partway through generating. The qualification concerns Covered Models: these, with Claude Opus 5.6 as an example, need 30-day retention unless your organization qualifies to run them under zero data retention, including in the advisor role. The calls in question are those sent to `/v1/messages`, the Messages API endpoint, with the `advisor` tool, which is in beta.